Sometimes the kiln controller behind a pottery studio's firing assistant drops its connection without giving a reason. The code marks the tool answer as failed and, having no message to pass along, sends nothing else. What comes back puzzles the developer, who never used the flag that it names:

```text
content cannot be empty if `is_error` is true
```

Despite its wording, this Messages API 400 error covers two kinds of `tool_result`: one with `is_error: true`, and one with `status: "failed"`, the async tools way to mark a failure. Either kind triggers it when `content` is missing or empty. The fix is to say what failed, for example "The kiln controller stopped responding during the firing", and to use only text for it. Adding `is_error` doesn't help, since a block can't have both `status` and `is_error`.